The Zoom plugin's Video SDK troubleshooting guide for macOS, found in Anthropic's `knowledge-work-plugins` repository, has an entry headed "Camera/mic/share unavailable". For that symptom it directs the developer to check the macOS privacy permission prompts and the app's entitlements. It also says to confirm the device selection and the active session state, so the entry names four things to inspect in total.